**Claude for Education: who runs it and what they set up first**

Claude for Education is Anthropic's offering for universities. A university's account is set up and managed by three administrative roles: Admins, Owners, and Primary Owners. Students, faculty, and other people at the institution use the account that these administrators prepare.

The product is aimed at universities. An educator who teaches at the K-12 level has a separate option built for that setting, Claude for Teachers (claude.com/solutions/teachers), and should start there instead.

Preparation begins before the account is set up. Single sign-on (SSO) lets people log in to Claude through the university's SSO application, and JIT or SCIM provisioning concerns how users are provisioned into the account. Administrators should review three Claude Help Center articles in advance:

1. "Important considerations before enabling single sign-on (SSO) and JIT/SCIM provisioning"
2. "Set up single sign-on (SSO)"
3. "Set up JIT or SCIM provisioning"

After getting started with the plan, administrators decide which Education features the university will use and configure them in the account. Three features are offered for this choice:

- **Project visibility and sharing**, covered in the Help Center article of the same name.
- **Connectors**, which extend Claude's capabilities.
- **Web search**, covered in "Enable and use web search."

A university's Owner would therefore read the SSO and provisioning material first, set up the Claude for Education account next, and then choose among project visibility and sharing, connectors, and web search.